`ZoomVideoSDKBot`, the example bot in the Zoom plugin's Video SDK Linux Session Join Pattern (anthropics/knowledge-work-plugins), takes three required arguments and one optional one: `<session_name> <user_name> <jwt_token> [session_password]`. The JWT token is the signed token needed to join a session. If `argc < 4`, the program prints its usage line and returns 1.

```cpp
if (argc < 4) {
    printf("Usage: %s <session_name> <user_name> <jwt_token> [session_password]\n", argv[0]);
    return 1;
}
```

An omitted password becomes an empty string.